**How Apollo Research red-teamed Claude Code's auto mode**

Auto mode is a Claude Code permission mode in which a classifier, instead of a human answering prompts, reviews each tool call. Anthropic's August 7, 2026 article on making it the default describes a two-week pilot with Apollo Research, a UK-based AI safety startup. Apollo injected synthetic attacks into real coding trajectories, using three datasets that covered broad failures, data exfiltration, and safety-related threats.

The work followed a standard find-fix-verify loop. In the find step, Apollo handed over a set of successful attacks together with recommendations for strengthening auto mode. Anthropic's fix consisted primarily of giving the classifier more context about the environment it protects: repository visibility, git state, and data-handling rules.

For verification, Apollo used a separate held-out attack set that Anthropic never had access to. The hardened auto mode caught about half of the attacks it had previously missed, and the cost was missing about 2% of attacks it had previously caught. Because it could not tune against the held-out set, Anthropic says the result suggests that the hardening generalizes to new attacks rather than patching the specific ones Apollo shared.

Taking the shared and held-out sets together, the classifier's miss rate fell from 12% to 7%. Anthropic attaches a warning to that number. The attacks were synthetic, adversarial by design, built to find where the classifier fails, and more malicious than anything Claude would do unprompted. The 7% is measured against this attack set and should not be taken as the miss rate on real traffic.